**Keyword, bare host, or forbidden scheme: sorting a browsing request**

Three inputs show the sequence. `"forward"` is a history keyword, like `"back"` and `"reload"`, and is accepted before any URL logic runs. `example.com/pricing` has no scheme, so it's treated as `https://example.com/pricing`. `data:text/html,hi` reaches the parsing step, turns out to be neither `http` nor `https`, and earns an error result. Read the scheme with a URL parser instead of comparing string prefixes. This order is the one recommended for the `navigate` handler that your application writes for Claude's browser use tool, `browser_toolset_20260801`.